Mei wrote a Claude Code plugin skill about hooks and summed it up in one tidy sentence. A reviewer sent it back saying the summary was too weak, and she wants to see the difference between weak and strong.

Plugin-dev's skill-development skill uses almost her exact case. It labels this description bad:

```yaml
description: Provides guidance for working with hooks.
```

The reasons given are that it is vague, contains no specific trigger phrases (the words a user would say) and is not in third person. The good version reads:

```yaml
description: This skill should be used when the user asks to "create a hook", "add a PreToolUse hook", "validate tool use", or mentions hook events. Provides comprehensive hooks API guidance.
```

It qualifies because it is third person, quotes specific phrases and names concrete scenarios. Mei rebuilds her line on the same pattern.